A planning calendar for one Claude model needs three entries. October 2026 marks the end of its training data and also its reliable knowledge cutoff, the point up to which what it knows is most extensive and reliable. December 21, 2026 was its release day. December 21, 2027 is the earliest it can be retired. These dates belong to Claude Sonnet 5.6, listed with the status Active (latest).